Coaches using a fitness-planning tool sometimes receive half a workout plan with no sign that anything broke. The Java code passes a one-line lambda that prints each piece of Claude's reply, and nothing in it learns whether the reply finished or failed.

In the Anthropic Java SDK, an async stream's `subscribe()` method also accepts an `AsyncStreamResponse.Handler`. Its `onNext` method receives every chunk, and its `onComplete` method reports how the stream ended. The `Optional<Throwable>` argument holds a value if the stream failed and is empty after a normal end.

```java
client.async().messages().createStreaming(params).subscribe(new AsyncStreamResponse.Handler<>() {
    @Override
    public void onNext(RawMessageStreamEvent chunk) {
        System.out.println(chunk);
    }

    @Override
    public void onComplete(Optional<Throwable> error) {
        if (error.isPresent()) {
            System.out.println("Plan incomplete, please try again");
        } else {
            System.out.println("Plan ready");
        }
    }
});
```

`params` is the request's `MessageCreateParams`. The imports are `com.anthropic.core.http.AsyncStreamResponse`, `com.anthropic.models.messages.RawMessageStreamEvent` and `java.util.Optional`.